**Setting an OpenTelemetry conversation ID on one Claude API call in PHP**

*Need to tag a single Messages request with a conversation ID for tracing. Anthropic PHP SDK. Is it a message parameter?*

It's a request option. Pass `requestOptions` to the call, with an `openTelemetry` array containing a `conversationId` key:

```php
use Anthropic\Client;

$client = new Client();

$message = $client->messages->create(
    maxTokens: 1024,
    messages: [['role' => 'user', 'content' => 'Hello, Claude']],
    model: 'claude-opus-5-6',
    requestOptions: ['openTelemetry' => ['conversationId' => 'conv_42']],
);
```

The arguments `maxTokens`, `messages` and `model` describe the request to `claude-opus-5-6`, while `requestOptions` holds the OpenTelemetry setting. Because the ID `conv_42` is given in the request options of this call, it is set for this single call. Spell the key as `conversationId`, nested under `openTelemetry`.